**`context-1m-2025-08-07` and the other removable headers**

`context-1m-2025-08-07` is one of several beta headers that Claude Sonnet 5.6 doesn't need. What to remove depends on the model you are migrating from:

| Header | Remove when coming from |
| --- | --- |
| `context-1m-2025-08-07` | Claude Sonnet 4.5, Claude Sonnet 4, Claude Haiku 4.5 |
| `interleaved-thinking-2025-05-14` | Claude Sonnet 4.5, Claude Sonnet 4, Claude Haiku 4.5 |
| `output-128k-2025-02-19` | Claude Sonnet 4 |
| `token-efficient-tools-2025-02-19` | Claude Sonnet 4 |

The interleaved thinking header can go because adaptive thinking on Claude Sonnet 5.6 runs between tool calls automatically.